Calendar files on a youth-league scheduling site are tiny, so one begins and finishes saving before the click even returns. The developer's event log holds both moments, and her code copies the two into the same result.

The browser use tool (`browser_toolset_20260801`) allows at most one entry per `download_id` (the identifier your application assigns to a download) in a single `browser_state` block. For a download that starts and ends within one call, send `download_completed` alone and skip `download_started`:

```json
"state_changes": [
  {
    "type": "download_completed",
    "download_id": "dl-7",
    "url": "https://example.com/schedule/u12.ics"
  }
]
```

Slower files follow a related rule. `state_changes` records events and isn't an inventory of downloads in progress, so each event is reported once. After sending `download_started`, say nothing more about that file until it completes or fails, and omit `state_changes` when there is nothing to report, because an empty array is rejected.